**If I ask the Smartling MCP server for a quick translation, it uses our team's own terminology, right?**

Yes. The Smartling MCP server, listed in the Claude plugin marketplace, translates text instantly through Smartling's MT API, and it applies three things belonging to the user when it does so: the glossary, the style guide and the preferred terminology. The plugin's listing names getting an instant translation as one of the tasks that people already working in Smartling can do without leaving their AI assistant.